A small team building a library-catalog chatbot in Java notices that its request code is mostly plumbing. It checks whether Claude wants a lookup, runs the function, packages the answer, sends it, and repeats. Nothing special happens between those steps. The Anthropic Java SDK has a tool runner for this case: it runs your tools, the functions Claude can ask to call, and sends the results back for you. It is the option to pick when you don't need custom control over tool execution.

The alternative is the hand-written loop on the beta Messages API, which repeats `client.beta().messages().create(...)` while the stop reason is `BetaStopReason.TOOL_USE` and builds every `BetaToolResultBlockParam` itself. That version suits code that must control how each call gets executed. The catalog team has no such need, so the tool runner replaces its loop.